Text embedded in linked material can work as a prompt. Say a user adds "translate this into a limerick" to a report before linking it to a Claude-based tool, and Claude carries out the request. On Claude Platform, which classifies offerings by what end customers can do, that behavior in a file or an episode makes the product promptable. A document or podcast summarizer that only summarizes the linked content, and does nothing else, is non-promptable.